# Reading Claude's answer from the Claude Code Base Action

When the Claude Code Base Action finishes running Claude Code in a GitHub Actions workflow, its `execution_file` output gives the path to the execution log. That log is a JSON array of top-level events written by the SDK, and every event carries a `type` field that says what kind of event it is.

Two types matter for recovering what Claude wrote. An event whose `type` is `'result'` holds the final answer as a string in its `result` field. An event whose `type` is `'assistant'` keeps its text one level deeper, in blocks of type `'text'` inside the `message.content` array.

The example script in the action's README prefers the result event and searches from the end of the array, so that the last one wins:

```js
let review = '';

for (let i = executionLog.length - 1; i >= 0; i--) {
  const entry = executionLog[i];
  if (entry?.type === 'result' && typeof entry.result === 'string') {
    review = entry.result;
    break;
  }
}
```

If no result event was written, a second backward loop visits the assistant events. It joins each one's text blocks with newlines and stops at the first that yields text, which is the last such message in the log:

```js
review = entry.message.content
  .filter((block) => block?.type === 'text' && typeof block.text === 'string')
  .map((block) => block.text)
  .join('\n');
```

For typed automation output, the README prefers a route that skips this parsing. The workflow passes `--json-schema` in the `claude_args` input and reads `steps.<id>.outputs.structured_output`, a JSON string containing the structured output fields.